Dynatrace offers observability built for the age of AI, and Datadog offers AI-powered observability and security. Anthropic lists each of them as a partner platform for OpenTelemetry tracing with the Claude API and the Anthropic SDK. They receive traces over the OpenTelemetry Protocol (OTLP). A trace covers one request in full, with a span for each step, such as a model request or a tool use.